**Private plugin marketplaces in Claude Code**

A private marketplace is a plugin catalog in a repository that needs credentials to clone, on GitHub or any other git host. You add it with the commands used for a public one: `/plugin marketplace add` in a session or `claude plugin marketplace add` in the shell. Claude Code clones it using the git credentials already on your machine and never prompts for any. Those same credentials apply when you run `/plugin install`, `/plugin marketplace update`, and `claude plugin update`.